**Does turning off Claude artifact apps stop everything that's running?**

*If I switch off Install as app, is that a complete kill switch? We also restrict sign-in with forceLoginOrgUUID.*

Mostly, with exceptions. Turning off a setting for installed artifact apps (beta, on Team and Enterprise plans) closes open apps and stops the programs they started. An organization setting change takes up to about an hour.

A computer that's offline can keep its last organization setting. A program an app started can keep running if it separated itself from the app, or when the user selects another organization. Limiting sign-in to listed organizations with `forceLoginOrgUUID` doesn't block earlier installs either: an app installed before still opens.

Installed apps and the permissions people gave stay, and they work again if you turn the setting back on.